**Q: We're building an agent that will refactor a huge monorepo unattended for several hours. Which Claude model is meant for that?**

A: That job matches Claude Opus 5.6, which you call on the Claude API with the model ID `claude-opus-5-6`. Anthropic built it for long-running agentic coding and knowledge work. Two of its typical uses describe your project directly: multihour autonomous coding agents and large-scale refactoring. The others are complex systems engineering, vision-heavy workflows, and computer use.

It isn't a niche pick for marathon jobs only. Claude Opus 5.6 is also the model to start with for most workloads, so if your team has other Claude features planned alongside the refactoring agent, it's the sensible first candidate for those as well.